An admin tool written in Java may need an inventory of the asynchronous request jobs, called Message Batches, that were sent to the Claude API, even when they span more than one page of results. Two chained calls in the Claude Java SDK cover this. First comes `client.messages().batches().list()`, then `.autoPager()`, which moves from page to page while the code handles one batch at a time.

```java
client.messages().batches()
    .list()
    .autoPager()
    .forEach(b -> System.out.println(b.id()));
```